**Q: Zoom RTMS SDK env vars. Which are mandatory?**

Two are required: `ZM_RTMS_CLIENT`, which holds your client ID, and `ZM_RTMS_SECRET`, which holds your client secret. The RTMS SDK quickstart in the partner-built Zoom plugin lists two optional variables for the webhook server, the endpoint that receives events such as `meeting.rtms_started`. `ZM_RTMS_PORT` sets the webhook server port and is shown as 8080, and `ZM_RTMS_PATH` sets the webhook endpoint path and is shown as `/webhook`.

```bash
# Required
ZM_RTMS_CLIENT=your_client_id
ZM_RTMS_SECRET=your_client_secret

# Optional
ZM_RTMS_PORT=8080           # Webhook server port
ZM_RTMS_PATH=/webhook       # Webhook endpoint path
```

The quickstart's setup step puts the two required variables in a `.env` file.